# Glossary: MCP names in the Anthropic TypeScript SDK

**Model Context Protocol (MCP).** The protocol through which a server offers tools, prompts and resources. TypeScript code that uses the Claude API can reach such a server in two ways.

**`mcp_servers`.** A Claude API parameter that lets Claude connect directly to remote MCP servers. It fits when the server is accessible by URL and tools are the only thing needed from it.

**MCP helpers.** Four functions that convert MCP types to Claude API types and so cut boilerplate. They are the choice for local servers, prompts, resources or more control over the connection. All four live under a beta import path:

```typescript
import {
  mcpTools,
  mcpMessages,
  mcpResourceToContent,
  mcpResourceToFile
} from "@anthropic-ai/sdk/helpers/beta/mcp";
```

**`StdioClientTransport` and `Client`.** Classes from the separate `@modelcontextprotocol/sdk` package, in `client/stdio.js` and `client/index.js`. They open the connection, which must exist before any prompt, tool or resource is fetched:

```typescript
const transport = new StdioClientTransport({ command: "mcp-server", args: [] });
const mcpClient = new Client({ name: "my-client", version: "1.0.0" });
await mcpClient.connect(transport);
```

**`mcpMessages()`.** Takes the `messages` returned by `mcpClient.getPrompt()` and prepares them for `anthropic.beta.messages.create()`.

**`mcpTools()`.** Takes the `tools` returned by `mcpClient.listTools()`, along with the MCP client itself, and produces the `tools` value for `anthropic.beta.messages.toolRunner()`. That method passes the model's inputs to the right tool and sends the result back.

**`mcpResourceToContent()`.** Turns the result of `mcpClient.readResource()` into an item for a message's `content` array.

**`mcpResourceToFile()`.** Starts from a `readResource()` result as well, but produces the `file` argument for `anthropic.files.upload()`.